**For my effort test I shrank `max_tokens` on the low runs and shortened the prompt to save money. Is that still a fair comparison?**

No, because several things now change at once. Anthropic's example program for comparing Claude effort levels (effort sets how many tokens Claude spends on a response) varies only the `effort` value. The model stays `claude-opus-5-6`, the prompt stays the same, and every request uses `max_tokens=16000`. In Python, inside the loop over levels:

```python
response = client.messages.create(
    model="claude-opus-5-6",
    max_tokens=16000,
    output_config={"effort": effort},
    messages=[{"role": "user", "content": prompt}],
)
```

Restore one prompt and one `max_tokens` value for all levels. A single run per level can still mislead because runs vary, so repeat the comparison over many prompts and look at averages.